**We followed the general instructions for offering EFS to customers, then noticed that Google runs our Claude deployment. Were we on the wrong track?**

Yes, if your platform is Claude Models on Google Cloud (Google managed). The main setup steps for offering Enterprise Frontier Safeguards (EFS) to customers are written for Claude Platform. The Google managed platform has separate Google Cloud setup steps for platforms, and you follow those instead. Revisit your model choice too. Beta support through the Messages API on this platform names three models, and every one is a Fable model: Claude Fable 5.2, Claude Fable 5.1 and Claude Fable 5. EFS itself is the feature that lets eligible customers use supported models with safety data in a bucket held by you or them.